Running Anthropic's fraud-review notebook for the first time, a freelance developer has his database connection string ready and wonders whether he must hand it to the agent or place it in the agent's sandbox.

For the notebook's connection pattern, he does neither. The README of the `mongodb_on_cma` package in claude-cookbooks, which supports the "Fraud Review Agent with MongoDB Atlas and Claude Managed Agents" cookbook, says that the MongoDB credential `MONGO_URI` lives only on the developer's side of the boundary. The reason is where the database code executes: `pymongo` runs in the notebook's host-side handlers, "never in the agent context or its sandbox." He keeps the credential on his own side, where those handlers run. The separate Path B image in `self_hosted_sandbox/` differs. It has `pymongo` inside a self-hosted sandbox, and `MONGO_URI` is an ordinary container environment variable there.